**I heard the stress-test file in the kit's toml run contained dead code, and that this actually counted in its favor. Did I get that right?**

Yes. In the run1-toml dogfood of Anthropic's `code-migration-kit-with-claude-code`, which migrated toml 0.10.2 from Python to TypeScript, the stress-test file encoder.py contained two dead branches: a Python 2 guard at line 87 and an unreachable list branch at line 260. The run's posture was to port dead code one to one, which `selection.md` calls the "port-dead-code-1:1 posture". Those two branches gave the stress test a way to check that posture, so they appear in the score rationale for choosing the file.